The agents, sessions, and environments endpoints are where the data handling terms for async tools in Claude Managed Agents apply:

* `/v1/agents`
* `/v1/sessions`
* `/v1/environments`

Async tools are the beta feature that lets an agent continue while its tool calls run. On these three endpoints the terms state two things. The feature is not eligible for HIPAA, a status shared by all Managed Agents sub-features. It is also not eligible for zero data retention (ZDR), except for self-hosted Managed Agents under Legacy ZDR.